**Why would Anthropic's Go client need an import from `aws-sdk-go-v2` when I'm authenticating to Bedrock with a token and have no AWS keys?**

The token travels inside an `aws.Config`, and that type comes from `github.com/aws/aws-sdk-go-v2/aws`. The Anthropic Go SDK's `bedrock` package wraps your Amazon Bedrock bearer token with `NewStaticBearerTokenProvider`. You put that provider in the config's `BearerAuthTokenProvider` field, set `Region`, and hand the config over through `bedrock.WithConfig`:

```go
import (
	"github.com/anthropics/anthropic-sdk-go"
	"github.com/anthropics/anthropic-sdk-go/bedrock"
	"github.com/aws/aws-sdk-go-v2/aws"
)
// ...
	cfg := aws.Config{
		Region:                  "us-west-2",
		BearerAuthTokenProvider: bedrock.NewStaticBearerTokenProvider("your-bearer-token"),
	}
	client := anthropic.NewClient(bedrock.WithConfig(cfg))
```

Requests then go through `client.Messages.New`. Claude models numbered 4.6 or lower don't support API version `2026-10-21` on Bedrock, so use the last major SDK version before it for them.